**Q: Does the token in an `ant` profile follow along automatically once I point its `workspace_id` somewhere new?**

It does not. In the `ant` CLI for the Claude API, `ant profile set` edits the profile's configuration only. Credentials that were issued before the edit stay bound to their original target, and the API shows the resources of the workspace that the token belongs to. Retargeting a profile therefore takes two steps: change the key, then log in again under the same profile to mint a token for the new workspace.

```sh
ant profile set workspace_id wrkspc_01... --profile <name>
ant auth login --profile <name>
```

Run `ant auth status` afterwards to see which workspace is active.